An in-house platform engineer hears that the lawyers already track rule changes with a Claude Code plugin. He is asked to run the same thing behind the company's workflow engine, and he wonders whether he must rebuild the logic from scratch.

He does not. In Anthropic's claude-for-legal repository, the `reg-monitor` directory is the Managed Agent cookbook for `POST /v1/agents`. It shares its source with the `reg-change-monitor` Claude Code agent and with the `reg-feed-watcher` and `policy-diff` skills of the regulatory-legal plugin.

Every agent in the repository ships two ways, as a Claude Code plugin and as a Claude Managed Agent template. The template directory is a deploy manifest that references the canonical system prompt and skills from the matching plugin, so there is one source of truth. His job is to adapt and deploy that manifest.